A `.env` file is where an Anthropic API key is stored when calling Claude from a Python notebook. The file sits in the same directory as the Jupyter notebook and holds the key under the name `ANTHROPIC_API_KEY`:

```bash
ANTHROPIC_API_KEY="your-api-key-here"
```

Storing the key there keeps it out of the code and prevents it from being committed to version control by accident. Always add `.env` to the `.gitignore` file as part of this setup.